**Don't postpone or repeat the exchange**

Delaying the token exchange, for example until the user finishes a long form, can break a Sign in with Claude (beta) integration, because the value being exchanged expires 5 minutes after it's issued. Reusing it doesn't work either, since it's valid for a single use. The back end should run the callback checks on `state`, `iss` and `error` and, as soon as they pass, request the ID token. The short-lived value behind both limits is the authorization code, delivered in the callback's `code` parameter.